# How to follow an MCP task in a Claude Code cloud session or claude.ai chat

An MCP task is a long-running job that an MCP (Model Context Protocol) server runs on its own side after answering a tool call with a task instead of a finished result. In the cloud, tasks work with claude.ai connectors that support them on protocol revision 2026-07-28.

**1. Start the job and leave if you want to.** You don't have to stay. Once the task completes or fails, Claude usually picks up the result without being asked, even if the session has stopped for inactivity.

**2. Prompt a check if nothing has arrived.** Send a message in the session or chat, and Claude Code checks the task again.

**3. Check or stop it where it began.** Ask Claude in the cloud session or chat that started the task, for example `stop the export task`. In a claude.ai chat on a computer, you can also hover over the tool call that started the task and select **Stop** if it appears.

**4. Confirm the stop.** After either kind of stop, the server may still finish the job, so ask Claude to check the task afterward. If the job is still going, look for a way to cancel it among the server's other tools or in the service that runs it.

**5. Respond to two reports that change your plan.**

- If Claude says the task was cancelled because it asked you a question, that session or chat can't take your answer. Start the task again from an interactive Claude Code terminal session.
- If Claude says the task reached the seven-day tracking limit, the job can still be running. In a cloud session, ask Claude to check it again. In a chat, ask Claude to find the outcome with the server's other tools.